**Decision guide: where should an MCP host look up a skill folder's contents?**

Under SEP-2640 (MCP Skills Extension, Final, created 2026-04-23), a host can learn about a skill's files in several ways. The skill entry, returned by `skills/list` or `skills/get`, has a `resources` field that is either a manifest of files or the string `"dynamic"`. The optional `resources/directory/read` method, callable only on servers that declare `directoryRead: true`, lists a directory's direct children.

**The entry carries a manifest.** The host already holds the complete file list and MAY answer a question such as "what is in `templates/`?" from the entry alone.

**The entry says `"resources": "dynamic"`.** A directory read is how the files of such a generated skill get discovered. It adds no integrity: the skill offers none, cannot be content-bound, and a host MAY decline to load it.

**The tree is not a skill.** With no skill entry to consult, a directory read is the fitting tool if the server supports the method there.

**The host wants the server's current view without refreshing the entry.** A directory read gives that live observation, which may run ahead of or behind the manifest. No shared version or cache token tells the host whether the two describe the same snapshot. The manifest stays authoritative for what may be read under the current approval, and hosts MUST NOT treat the directory result as extending it. If a manifest file is missing from the live result, the server no longer serves it, a read will fail, and the remedy is a `skills/get` refresh.

**`resources/list` looks tempting.** It cannot scope to a subtree, since it enumerates the server's entire resource space. Servers with large, generated or unenumerable catalogs may not implement a meaningful global listing in the first place.